A coworking-space operator exposes door controls at `https://mcp.example.com/rooms` and billing at `https://mcp.example.com/rooms-billing`. A different OAuth service protects each, and the developer worries that the similar paths will send token requests to the wrong one.

For workload authorization grants, a self-hosted Claude Managed Agents server takes this mapping from `agent_identity.wag.authorization_servers`. Every entry has two required fields. `issuer` is the authorization server's issuer URL, exactly as its metadata gives it. `urls` holds the URL prefixes of the MCP servers that it protects.

Prefixes match whole path segments, so `https://mcp.example.com/rooms` covers `/rooms/east` but not `/rooms-billing`, which gets its own entry. Scheme, host, and port must be the same as well. The thing to avoid here is a prefix with no path, such as `https://mcp.example.com`, since that covers every path on the host.